Reordering tools can cause issues in a Python application that enabled Claude API prompt caching by writing to `tools[-1]["cache_control"]` directly. That direct edit works, but it changes the original tool definition. Keeping the originals untouched avoids the problem, so the better approach marks a copy of the last tool inside a copy of the list:

```python
tools_clone = tools.copy()
last_tool = tools_clone[-1].copy()
last_tool["cache_control"] = {"type": "ephemeral"}
tools_clone[-1] = last_tool
params["tools"] = tools_clone
```

In this code, `tools` is the non-empty list of tool schemas, and the cloned list is what goes into the request parameters, `params`.